Claude Code operates git directly. It can stage changes, write commit messages, create branches, and open pull requests. A commit can be requested from the terminal in one line:

```bash
claude "commit my changes with a descriptive message"
```

Beyond the local repository, Claude Code also works in CI (continuous integration). There it can automate code review and issue triage, using either GitHub Actions or GitLab CI/CD.